A pricing report with a leftover TODO, an uncited claim or a missing competitor row falls short of the example criteria for a Claude Managed Agents (beta) report outcome. Those criteria want one `report.md` in `/mnt/session/outputs/`, a source URL behind each claim and a summary table that gives every competitor one row. Prices must be current as of the run date, with each row stating where its price was read, and no placeholder text, TODOs or empty sections may be left. Together they form the starter rubric sent with a `user.define_outcome` event, a starting point that developers tune.